**What is a "vault" in Claude Managed Agents?**

*I'm brand new to Managed Agents and keep running into the word "vault". I figured it was somewhere agents save their output files. Am I close?*

Not quite: its purpose is credentials. In Claude Managed Agents, a vault stores credentials so that agents can use them during sessions. The Claude API represents one as a `BetaManagedAgentsVault` object, and the vault endpoints belong to the beta part of the API. If you know a vault's unique identifier, you can fetch its object with `GET /v1/vaults/{vault_id}`; Anthropic's example requests for that call include the header `anthropic-beta: managed-agents-2026-04-01`.